The tool runner in the Anthropic Ruby SDK automatically handles the tool execution loop for the Claude API. It is called through the `beta` namespace as `anthropic.beta.messages.tool_runner`, its `tools` array holds instances of `Anthropic::BaseTool` subclasses, and `each_message` passes each message to your block.

```ruby
anthropic = Anthropic::Client.new

class ProductInput < Anthropic::BaseModel
  required :lhs, Float
  required :rhs, Float
end

class Multiplier < Anthropic::BaseTool
  input_schema ProductInput

  def call(expr)
    expr.lhs * expr.rhs
  end
end

anthropic.beta.messages.tool_runner(
  model: Anthropic::Model::CLAUDE_OPUS_5_6,
  max_tokens: 1024,
  messages: [{role: "user", content: "What's 15 * 7?"}],
  tools: [Multiplier.new]
).each_message { |message| puts message.content }
```